**Q: Am I right that every single metric in a report-builder spec has to say where its data comes from, even when the spec already lists its connectors?**

Yes. The report-builder skill in Anthropic's Small Business plugin writes each metric of a report spec, its saved definition of a report, on one line with a name, a formula and a source in square brackets:

```
<name>  =  <formula>  [source]
```

A line from one of the skill's sample specs shows the pattern filled in:

```
Labor percent  =  payroll expense / net revenue          [QuickBooks]
```

The skill's rule is "Every metric names its source." Its reasoning is that a metric without a source is a metric nobody can reproduce next month.